Amara's support bot has a habit she coded long ago: each time it returns tool output to Claude, it adds a reminder sentence to the same message. She is now letting a model-written script call her ticket-lookup function and asks what her handler needs to change.

With programmatic tool calling on the Claude API, the script runs in a code execution container, and its calls to her tools come back as `tool_use` blocks, just like direct calls. Her code answers with `tool_result` blocks. Those results must be the whole user message, so the reminder sentence has to go. In Python, with `m` as the response, `history` as the conversation and `lookup_ticket` as her function:

```python
results = [
    {"type": "tool_result", "tool_use_id": b.id, "content": lookup_ticket(**b.input)}
    for b in m.content
    if b.type == "tool_use"
]
if results:
    history.append({"role": "user", "content": results})
```